**Internal OAuth server, routed through our MCP tunnel, split metadata already published. Anything left to check before the Owner adds the connector?**

One thing. Open the MCP server's `/.well-known/oauth-protected-resource` document and look at `authorization_servers`. It has to list the hostname of the authorization server's route on the tunnel, or sign-in can fail.

If the hostname is there, the Owner follows the standard Claude Enterprise steps in claude.ai: add a custom connector under **Organization settings > Connectors** and leave **Tunnel OAuth configuration** off. If the hostname is missing, edit that document so it lists the route's hostname. The same check applies when the authorization server isn't internal but its source-IP allowlist blocks Anthropic, provided it has both a tunnel route and split metadata.